Helping businesses and individuals protect their assets and manage risks in over 200 countries and jurisdictions is the work of AIG, a global insurance organization. Anthropic profiled the insurer among its customer case studies under the title "Reinventing commercial underwriting," an account of how AIG set out to embed AI at the core of its underwriting business and built workflows on Claude.